The `speed` parameter, set to `"fast"`, enables fast mode for Claude Opus 5.6: faster output at premium pricing. On December 21, 2026, Anthropic launched it on Claude Models on Google Cloud (Anthropic managed) and on Claude Models on Google Cloud (Google managed). On the Google managed offering, the parameter belongs on a Messages API request, and Google Cloud sets the prices.

```json
{
  "speed": "fast"
}
```